The pre-commit check in a web agency's repository never fires when its end-of-session script commits leftovers. That script is a `post-session` hook on a Claude Code self-hosted runner (public beta on Team and Enterprise plans). On v2.1.280 or later, `core.hooksPath` is `/dev/null` in the `checkout` and `post-session` hooks unless you supply a value, so git skips `.git/hooks` and any hooks directory that `~/.gitconfig` names.

To supply one, export it in the runner's environment:

```bash
export GIT_CONFIG_COUNT=1
export GIT_CONFIG_KEY_0=core.hooksPath
export GIT_CONFIG_VALUE_0=/opt/agency/git-hooks
```

The runner also reads `core.hooksPath` from the system git configuration. It uses that value only when the runner's user can't write that file, the directory it names, or the hook files in it. When the runner ignores a value, a `[runner:warn]` line at startup names the value and the reason.